Claude for Financial Advisors divides the work between Claude and the human advisor. Within this Claude Cowork plugin, Claude gathers, organizes, summarizes, compares and presents information. The advisor exercises judgment, makes the recommendation and gives the advice. The plugin's marketplace listing carries this notice: "For financial professional use only; not investment, legal, or tax advice."